Getting an Expo app onto TestFlight, the Google Play Store or the iOS App Store through the paid EAS service involves a build and a submission, and the file `eas.json` has profiles for both. In the Expo plugin from the Claude marketplace, the skill that handles these steps and the profile configuration is `eas-app-stores`.